**Credentials for Resumable Messages**

Resumable Messages, the beta feature that continues a paused Claude response with a resumption token, is authenticated according to where the request runs. On the Claude API, a developer can sign in interactively with the CLI, and requests take their access token from that sign-in. Other credentials are possible there too. On a cloud platform, requests use the credentials of that platform. Cloud platforms also have their own rules for the feature, which are worth reading first because some prevent a lost token or a higher cost.